**After a suspected breach, and before one: tasks that stay with you**

Suspecting a breach on an MCP tunnel obliges your organization to notify Anthropic. Routine protection is yours too: guard tunnel tokens and TLS private keys, manage the server certificate and renew it ahead of expiry, set up OAuth on every Model Context Protocol (MCP) server, limit network access for those servers and the in-network proxy, and follow the deployment guidance. You also answer for whatever content and traffic crosses the tunnel and for meeting applicable third-party acceptable-use policies, Cloudflare's among them. The shared responsibility model for MCP tunnels on Claude Platform, a research preview, assigns these duties.